One warranty claim at an appliance maker keeps failing while thousands of others convert cleanly. The customer never gave a serial number, which the JSON schema requires. The service uses structured outputs on the Claude API, and its home-made loop resends the claim, then silently deletes it.

Each failed response has the stop reason `schema_enforcement_failed`, which models later than Claude 5.5 can return when output doesn't match the schema. A resend can succeed, but it might not help in two cases: the input lacks a value that the schema requires, or the input is a case that the schema can't express.

After a repeated failure, the developer should confirm that the prompt and schema ask for the same keys and values. If they do, the claim should be logged or sent to a person instead of being dropped.